**Q: Claude Opus 4.6 spins up a subagent just to look through my code. How do I rein that in?**

Claude Opus 4.6 is strongly inclined toward subagents (delegated helpers) and may launch one where a plain grep call would be quicker and enough. Claude Opus 5 likewise delegates more readily than its predecessors. State in your prompt when delegation is warranted:

```text
Use subagents when tasks can run in parallel, require isolated context, or involve
independent workstreams that don't need to share state. For simple tasks, sequential
operations, single-file edits, or tasks where you need to maintain context across steps,
work directly rather than delegating.
```

This reserves subagents for parallel, isolated or independent work and directs Claude to handle small or step-by-step jobs itself.